**Where the setup path splits after Configure appears**

After accepting the terms and gaining access on Claude Platform, one company moves on to adding cloud resources while another has no storage bucket of its own to supply. What each company uses decides its path. Adding cloud resources is the next step in the setup guide for Enterprise Frontier Safeguards (EFS), which is in beta. Going without a company-owned bucket is the case for those using only Enterprise Data Controls.